**Q: A colleague told me `/validate-data` wants chart titles to state the finding instead of only naming the metric. True?**

Your colleague is right. The presentation checks in the QA checklist of `/validate-data`, a skill from the data plugin in Anthropic's knowledge-work-plugins repository, say titles state the insight, not just the metric, and that date ranges are specified.

Four other presentation checks go with it. Bar charts start at zero, axes are labeled and scales stay consistent across panels. Numbers have appropriate precision, consistent currency and percentage formatting, and thousands separators where needed. Known limitations and assumptions are stated explicitly. Finally, someone else should be able to recreate the analysis from the documentation provided.